An office manager at a small roofing company asks why Claude will total the crew's hours but keeps handing the final decisions back to the owner. Invoices get fixed after the fact all the time, she reasons, so why the extra caution here?

The payroll-prep skill in Anthropic's small-business plugin answers that directly. It treats payroll as the finance workflow with the least room for error. A wrong invoice gets corrected next week. A wrong paycheck is a person who cannot cover rent, and the skill calls it the fastest way for an owner to lose a crew.

Everything in payroll-prep is built around that asymmetry, on the principle "the machine assembles and checks, the owner decides." In practice Claude gathers timesheets, totals hours and raises flags, and the roofing company's owner approves the run line by line before money moves.